**What the Java client does while waiting on a long Claude API response**

During a long request, a connection can look unused to the network it crosses, and some networks close connections in that state. The result may be a failure or timeout with no reply from Anthropic. To lessen this effect, the Anthropic Java SDK periodically pings the API and thereby keeps the connection alive. Since pinging only reduces the problem, streaming is still worth considering for long work, especially with a high `maxTokens` setting.